# Annotated command reference: finding things by name and label in a self-hosted Managed Agents stack

A session on the self-hosted Claude Managed Agents Compose stack (for development, not production) involves four things that you often have to locate: an agent, an environment, the session itself and a sandbox container. The `ant` commands below run in the terminal where `ant` is pointed at your server. The `docker ps` command is run in the Compose terminal.

**Agent, by name.** This example selects the agent called `Quickstart agent`:

```bash
AGENT_ID=$(ant beta:agents list --format raw \
  --transform 'data.#(name=="Quickstart agent").id' --raw-output)
```

**Environment, by name.** The name to match is `compose-sandbox`, which is what the Compose stack calls its environment:

```bash
ENVIRONMENT_ID=$(ant beta:environments list --format raw \
  --transform 'data.#(name=="compose-sandbox").id' --raw-output)
```

**Session, captured at creation.** Starting a session takes the two IDs from above. The transform `id` picks out the new session's ID so that the shell can hold on to it:

```bash
SESSION_ID=$(ant beta:sessions create --agent "$AGENT_ID" \
  --environment-id "$ENVIRONMENT_ID" --transform id --raw-output)
```

**Sandbox container, by label.** A sandbox container is where the session's tool calls execute. Filter Docker's list with the stack's label:

```bash
docker ps --filter label=cma-server.sandbox
```

Containers are the short-lived item among the four. About a minute after a turn ends, the container exits, and a new one starts when the session receives its next message. Empty output can therefore mean that you looked too late. To catch a container, have the agent make another tool call, such as running `hostname`, and repeat `docker ps` while the reply is in progress.